**I'm new to this and want to put together a survey without clicking around too much. My understanding is that the SurveyMonkey plugin for Claude can actually build and edit surveys, and doesn't only read them. Have I got that right?**

You have. The SurveyMonkey plugin's listing in the Claude marketplace includes eight tools for building and editing surveys. Three work at the level of the whole survey: `generate_survey_plan`, `create_survey` and `update_survey`. One, `add_page`, deals with pages. The remaining four handle questions: `add_question`, `edit_question`, `delete_question` and `reorder_questions`. Of the plugin's 20 listed tools, `delete_question` is the only one whose name starts with "delete". These tools match the "Design surveys" part of the listing's summary line, "Design surveys, collect responses, and analyze results."